`earlierNames: false` marks a new install in the values file for the `cma-server` Helm chart of self-hosted Claude Managed Agents. The file, `cma-server-values.yaml`, also names your registry, database and environment:

```yaml
earlierNames: false
image:
  registry: us-docker.pkg.dev/my-project/cma
database:
  url: host=10.20.0.5 port=5432 user=cma_server dbname=cma_server sslmode=require require_auth=scram-sha-256
environments:
  - name: default
    namespace: cma
```

Substitute your own registry and database address, and drop `require_auth` if the database doesn't store passwords as SCRAM. A top-level `release` line is added separately so that later upgrades work.